**Q: How does the ip-legal plugin's `ip-clause-review` keep one matter separate from another?**

The skill, in anthropics/claude-for-legal, checks `## Matter workspaces` in the practice-level CLAUDE.md. If `Enabled` is `✗`, the default for in-house users, it uses practice-level context and the matter machinery stays invisible. If workspaces are enabled but no matter is active, Claude is told to ask which matter applies, and the user runs `/ip-legal:matter-workspace switch <slug>` or says `practice-level`.

With an active matter, the skill loads that matter's `matter.md` for context and overrides, and writes outputs to `~/.claude/plugins/config/claude-for-legal/ip-legal/matters/<matter-slug>/`. It forbids reading another matter's files unless `Cross-matter context` is `on`.